Owners who mistake a custom connector for a first-party integration won't look into it when their data quietly goes stale. A sign-off like "All set — ServiceTrade is connected." encourages that mistake. A better message names the ways the link can fail, with example lines such as "The token expires in 90 days" and "If they change their API, this stops working. No warning from their side." Anthropic's Small Business plugin directs Claude to give this kind of explanation in its build-connector skill.